Chats and comments are not carried over when work moves from standalone Claude Design (claude.ai/design) to Claude. That covers your chats with Claude and the comments on your projects and design systems. Both stay in the standalone version, which closes on December 14, 2026, and they are deleted some time after that. A project download includes neither of them, so save anything you need from them before the close.